Getting a participant's machine ready for Anthropic's Agent Battle workshop means installing dependencies, starting a Minecraft server, launching the bot and connecting it to the event relay. One script in the `agent-battle/` directory of `anthropics/cwc-workshops` handles all of this: the participant launcher, `setup.sh`. When something breaks, the README offers a restart of that launcher as the blunt fix:

```bash
./setup.sh --restart && rm -f .agent_cache.json
```